A museum audio-tour company is moving its script generator from the Claude API to Google Cloud. It offers a fast tier on Claude Haiku 5.5 and a premium tier on Claude Fable 5.2, and both must keep continuing long scripts across requests.

Both tiers are covered. Resumable Messages are in beta on the Messages API, with the `resumption-2026-10-08` header, for the same models on four platforms: the Claude API, Claude Models on Google Cloud (Anthropic managed), Claude Models on Google Cloud (Google managed), and Microsoft Foundry (hosted on Anthropic). The models are:

- Claude Fable 5.2, 5.1 and 5
- Claude Mythos 5.2, 5.1 and 5
- Claude Opus 5.6, 5.5, 5 and 4.8
- Claude Sonnet 5.6, 5.5 and 5
- Claude Haiku 5.5

Other hosts have shorter lists. Microsoft Foundry (hosted on Azure), for instance, includes Claude Haiku 5.5 but no Claude Fable model.